HTTP 400 with error type `invalid_request_error` means the Claude API did not process the request. With the tool search tool, which lets Claude load deferred tools on demand, two setup mistakes lead there. Marking every tool `defer_loading: true` returns the message "At least one tool must have defer_loading=false. All tools cannot be deferred." A `tool_reference`, a pointer to a discovered tool, that names something undefined returns this body:

```json
{
  "type": "error",
  "error": {
    "type": "invalid_request_error",
    "message": "Tool reference 'unknown_tool' not found in available tools"
  }
}
```